The architecture overview for Claude for Excel, PowerPoint, and Word exists in two versions. One guide is titled "Claude for Excel, PowerPoint, Word: Architecture Overview (Anthropic first party)," and the other is "Claude for Excel, PowerPoint, Word: Architecture Overview (Third party platforms)." Claude Academy lists both among the references for teams that set up and govern Claude Cowork.